Updating many items through one Model Context Protocol (MCP) tool, such as `mcp__plugin_api_server__update_item`, calls for a loop in a Claude Code plugin's instructions. The list of items is obtained first, the same tool runs once per item with each outcome tracked as a success or failure, and a results summary is reported at the end. The plugin-dev mcp-integration tool-usage reference names this the batch operations pattern.

```markdown
Steps:
1. Get list of items to process
2. For each item:
   - Call mcp__plugin_api_server__update_item
   - Track success/failure
3. Report results summary
```